When a self-hosted Claude Managed Agents server on Docker Compose calls itself rather than the Claude API, check the terminal where `docker compose up` was run. Compose forwards the shell's values of two variables to the server: `ANTHROPIC_BASE_URL` and `ANTHROPIC_API_KEY`. Those variables belong only in the terminal used for the `ant` CLI. There, the base URL is `http://127.0.0.1:8400` and the key is the server API key, not the Claude API key.